No analysis rule appears in the `system.md` prompt of the anthropics/commerce-agents merchant agent on Managed Agents, and its manifest does not declare `run_analysis`, so that tool is not part of the hosted path. The hosted agent does still need its skill bodies loaded. The platform does this with the single built-in agent tool that is turned on, which is `read`.